Empty output alongside a printed token count is a recognizable symptom in Ruby code that streams from the Claude API. It appears when the program reads usage from the final message at the top and prints text below it. In the Anthropic Ruby SDK, the helper that returns the final message, `stream.accumulated_message`, does not return until the stream has ended, and `stream.text` yields nothing once the stream is consumed. The working sequence, on a stream from `client.messages.stream`, puts the text loop on top:

```ruby
stream.text.each { |text| print(text) }
puts stream.accumulated_message.usage.output_tokens
```